**Running a job and following its log over one MCP connection**

Suppose you want to start a job on an MCP server, wait for it, fetch a report and watch the log, all on a single connection. After `mcpdo connect my-server`, this call waits for the task to finish before returning; on a legacy connection it is task-augmented:

```bash
mcpdo @my-server tools/call --task start_job size:=large
```

Next, `mcpdo @my-server tools/call get_job_report` retrieves the report, and `mcpdo @my-server logging/tail` keeps running until you press Ctrl-C. The `mcpdo` session ends with `mcpdo disconnect my-server`.